**I'm new to this area. I heard that some companies roll Circleback out to everyone instead of a single team. Is that true, and what does it replace?**

It is true, according to Anthropic's case study on Circleback, the meeting intelligence platform built on Claude. The case study reported that companies were deploying Circleback organization-wide and using it to replace specialized tools that create information silos, where knowledge is locked away in separate places. It says this kind of adoption creates a shared source of truth that improves collaboration across departments. Replacing siloed tools with a shared source of truth is also one of the headline results that the case study lists for Circleback with Claude.